**If I ask a Claude Managed Agents agent to run my test suite, whose machine is executing it, and is the model's reasoning happening there too?**

The tests run in the container, an isolated compute instance where the agent's tools execute. Bash commands, file operations and code all happen there.

The agent loop is somewhere else. It runs on Anthropic's orchestration layer and acts on the container by issuing tool calls. So when the agent decides to run your suite, that decision comes from the loop on the orchestration layer, and the container's part is to execute the resulting bash command. The container is provisioned from an environment, the template you manage at `/v1/environments`.